**As I understand it, Anthropic's triage-nda skill considers an independent development carveout mandatory in an NDA. Have I got that right?**

Yes. The skill, part of the Legal plugin in the knowledge-work-plugins repository, takes the standard position that an NDA must include a carveout (an exclusion from the confidentiality obligations) for information independently developed without reference to or use of the disclosing party's confidential information. The risk it identifies if the carveout is missing is that claims could arise that internally developed products or features were derived from the counterparty's confidential information. Its redline approach is to add the standard independent development carveout. Missing critical carveouts, especially independent development or legal compulsion, are also among the conditions that earn an NDA the skill's RED classification, which means full legal review.